**Users tell us Claude's replies get weaker deep into a very long chat. Is that a real effect, and does the platform offer something for it?**

It is real: response quality degrades as a conversation grows. Compaction on Claude Platform addresses this by replacing older conversation content with a concise summary, so the active context stays small. That makes it useful for quality as well as for fitting inside the context window. On the Messages API you can get this automatically through threshold compaction, a beta feature that you enable with the header `compact-2026-01-12` and the `compact_20260112` strategy in `context_management.edits`. The API then summarizes older context when input tokens reach the threshold, which is 150,000 by default.